**The variance draft I got from Claude Cowork is decent, but it doesn't sound like our usual commentary, and I can't tell which explanations are shaky. Any tricks?**

There's a fix for each problem. For style, give Claude Cowork an example to match: drop last quarter's commentary into the working folder, and Cowork matches its structure and voice.

For the shaky explanations, ask it to flag uncertainty by adding this line to your prompt:

```
flag any line where the driver isn't clear from the data
```

The flagged lines show you exactly where to dig before the review.